**Delete... in the sessions list**

**Delete...** is a right-click menu item in the sessions list of the Claude Code VS Code extension, and it removes a session permanently: you can't undo a delete. It applies to a session that isn't open in a chat. Two requirements must be met to use it, namely the **New Look** setting and Claude Code v2.1.339 or later. Archiving differs from deleting in that an archived session can be restored with **Unarchive session**.